**Saving memory by deleting old turns breaks a lab run**

To keep its database small, a lab-automation agent deletes every message older than the latest summary. One afternoon a plate-reader job finishes, the agent sends the reading to Claude, and the request fails with the `unexpected tool_use_id` error.

The agent uses threshold compaction on the Claude API (beta, `compact-2026-01-12`), which condenses earlier context into a `compaction` block, together with async tools, whose calls can deliver results later. The plate-reader call was running at the block: its latest `tool_result` before the block had `status: "running"`. With the earlier messages gone, the API had no call to pair the new `tool_result` with.

Deletion has to be conditional. When a call was running at the block, the agent returns the block in the usual way and leaves all original messages in front of it. Those messages stay even once the call has ended.